Picture an insurer whose chat window explains electric vehicle coverage, steers unrelated questions back to car insurance, and returns a quote after gathering a customer's details. Claude handles that last job with tool use, sending a request to an API that produces the quote. Developers who want to build this combination of product answers, topic adherence and tool-generated quotes can follow Anthropic's use-case guide named "Customer support agent", which uses car insurance as its example.